**`messages.N.content.M` as the starting point for removal**

`messages.N.content.M` opens the Claude API's "bound to a different conversation" 400 and names the `thinking` block that failed the history-editing check, on models such as Claude Opus 5.6 and Claude Fable 5.2. One recovery begins there: strip that block, strip each `thinking` block that follows it, and retry a single time. An exception widens the removal. When the history contains `role: "system"` messages, or two consecutive messages with the same role, all `thinking` blocks in the history must go.